**Does the maximum number of strict tools in one Claude API request depend on which Sonnet I call?**

Yes, and the gap is large. Claude Sonnet 5.6 accepts 256 strict tools, meaning tools that use strict tool use, in a single request. Claude Sonnet 5.5 stops at 20. The bigger number is part of the higher schema complexity limits on Claude Sonnet 5.6.

More room doesn't mean looser rules, though. With strict tool use or structured outputs, Claude Sonnet 5.6 returns a 400 error for most keywords that aren't part of JSON Schema, such as `nullable`, even where Claude Sonnet 5.5 accepts them. Remove or replace those keywords before you mark more tools as strict.